**GCS bucket, EFS, failed writes. Does the recovery clock start when I notice the problem?**

No. Both deadlines are measured from the time of the request. With Enterprise Frontier Safeguards (EFS, in beta) on Google Cloud Storage, Anthropic retries a failed write of Sealed Safety Data, the encrypted prompts, responses, and model reasoning. You have about 46 hours from the request to restore the bucket, and each workspace has to stay on that bucket, or you can lose the data. By about 72 hours after the request, Anthropic stops retrying and deletes it. Nobody can recover it at that point, and it isn't sent to Anthropic-managed storage. If you discover the failure a day late, the earliest affected requests have already used a day of their 46 hours.